Front-end developers adding Claude to a login page or a billing page have a specification to follow instead of designing from scratch. Anthropic documents what the control says, its markup and style rules, its colors and sizes, and the logo that it carries. That specification covers two purposes in Claude Platform OAuth, a prerelease beta service that may change and might not suit production: letting people sign in with Claude, and starting Linked billing. The controls are called the Claude sign-in button and the Linked billing button.